# Questions and answers on terminal sessions in Claude Code 2.1.327

These questions concern interactive use of Claude Code, Anthropic's coding tool for the terminal, as of version 2.1.327.

**A workflow paused at a usage limit, and I logged in. Why is it still paused?**
The release changed this on purpose. In the terminal, a workflow that paused at a usage limit stays paused after a login. It remains that way until the earlier login returns or you type a prompt.

**What happens when a long reply is cut off on a model that Claude Code does not recognize?**
On unrecognized models, a reply cut at 32,000 output tokens now continues, and the limit for the continuation is 128,000.

**Why does the selection on a permission prompt no longer wrap around?**
On most permission prompts, the arrow keys now stop at No instead of wrapping around the list of answers.

**What if I type a number higher than the last answer on such a prompt?**
The selection moves to No.

**What is `/tui classic`?**
It is the name added in 2.1.327 for the non-fullscreen renderer.

**Does `/tui default` need to be replaced with it?**
No. `/tui default` still works.